**Q: During an access review I compared IDs in our Claude usage report with our list of service accounts. One `svac_...` ID has no match. Was it deleted?**

Not necessarily. It can be an account that was never on your list. Usage from some Claude Managed Agents sessions is reported under an Anthropic-managed service account, and its ID has the `svac_...` form. That account isn't listed with the service accounts that your organization creates, so a lookup against your own list finds nothing.

This applies to the usage report of the legacy Usage and Cost API (`/v1/organizations/usage_report/messages`) in Claude Console organizations. Only some Managed Agents sessions are reported this way, so don't read that account's total as all of your Managed Agents usage.